A chat backend might reuse one Anthropic Python SDK client for many users and want each traced Claude API call labeled with its own conversation. The label can be applied call by call on a copy of the client: spread the current `client.open_telemetry` settings into a new dict, add `conversation_id`, and hand the dict to `with_options()`. Skipping the spread drops the existing settings, since the option is replaced as a whole.

```python
from anthropic import Anthropic
from opentelemetry.sdk.trace import TracerProvider

client = Anthropic(open_telemetry={"tracer_provider": TracerProvider()})

reply = client.with_options(
    open_telemetry={**client.open_telemetry, "conversation_id": "conv_42"}
).messages.create(
    model="claude-opus-5-6",
    max_tokens=1024,
    messages=[{"role": "user", "content": "Where is my order?"}],
)
```